Whether a memory's text appears in a Claude Managed Agents (beta) response depends on the view in effect. Fetching one document from a memory store through `GET /v1/memory_stores/{memory_store_id}/memories/{memory_id}` (GetMemory, the `retrieve` method) uses the full view by default. For list endpoints, the caller chooses whether `content` is populated by passing `view: "basic"` or `view: "full"`.